Allowing `localhost` with no port in the Claude Code sandbox covers all services running there, and a bare IP address works the same way, because an entry that names no port applies to all ports. When a sandboxed command needs just one port on a host, append a colon and the port number, as in `api.example.com:443`. This `:port` suffix is an optional part of any entry in the `sandbox.network.allowedDomains` setting.